**Q: Our company pays vendors in crypto and keeps its books in Xero. Does the TRES Finance plugin for Claude Code have anything that ties an on-chain payment to the bill it settles?**

Yes, the `tres-invoice-bill-matching` skill does that job. It matches transactions in the TRES ledger to invoices and bills held in your ERP, the connected accounting system, covering both accounts payable (AP) and accounts receivable (AR). You use it to close an open invoice or bill against a blockchain transaction. Once the match is made, you can optionally push the matched entry to the ERP. The supported systems are Xero, QuickBooks Online and NetSuite, so a Xero setup is covered, provided the Xero integration is connected in TRES.